# Troubleshooting: sign-in and policy errors in Claude Code voice dictation

Voice dictation in Claude Code sends audio to Anthropic's transcription service, and the `/voice` command is offered only while a claude.ai account is the active sign-in. Several messages trace back to that rule.

**`/voice needs a Claude subscription` or `/voice isn't available with <provider>`**
Run `/login` if you are not signed in with a claude.ai account. If you are signed in, look for a credential that outranks it. `ANTHROPIC_API_KEY`, `ANTHROPIC_AUTH_TOKEN`, an `apiKeyHelper` setting and a third-party provider each take precedence over a claude.ai sign-in. Remove whichever is in use, then restart Claude Code.

**`Voice mode needs a Claude.ai account`**
Claude Code looked for a usable claude.ai sign-in, either when `/voice` ran or when a recording started, and found none. Sign in again with `/login`.

**`Voice mode is disabled by your organization's policy`**
An administrator policy for your organization has switched dictation off. Ask your organization administrator whether voice dictation is available to you.

**`Voice stream error: WebSocket upgrade rejected with HTTP <status>`**
A server answered and refused the connection with the status shown, so a network outage is not the cause. A status in the 400 range usually points to a stale sign-in, or to a proxy or bot-protection service that responded in place of the transcription service. Refresh the sign-in with `/login`, and if the same status returns, check whether a VPN or proxy sits on your network path. When the rejection arrives while you are still recording, Claude Code makes one retry for a status outside the 400 range before displaying the message. A 400-range status gets no retry.